grow-pipeline, a sales skill in Anthropic's Small Business plugin, names Apollo (or Clay) together with HubSpot as its full connector path. Connecting a mail account, either Gmail or Microsoft 365, adds the ability to send. None of these connectors is required. Without them, web research and an uploaded customer CSV serve as the input, the output is a ranked prospect list plus drafted outreach that the owner sends by hand, and the log is kept in a spreadsheet. The skill says of that setup, "That is a real run."